The reg-gap-analysis skill in the ai-governance-legal plugin of Anthropic's claude-for-legal repository states limits on what it does. It plans fixes for the gaps it finds between an AI regulation and a team's governance, but it does not implement them. It also does not substitute for sector-specific legal counsel where specialized knowledge is required, and it names healthcare AI and financial services model risk management as examples.